A bootcamp instructor, Samuel, teaches one cohort in TypeScript and another in Python, and he wants a single Claude Code slash command to offer each group sensible tooling choices. The context-aware example command in the interactive-commands reference of the plugin-dev command-development skill (anthropics/claude-plugins-official) detects the project's language and then branches, using AskUserQuestion, the tool that asks the user to pick options. A detected TypeScript project gets this question:

```markdown
Question: "Which TypeScript features should we enable?"
Options:
  - Strict Mode (Maximum type safety)
  - Decorators (Experimental decorator support)
  - Path Mapping (Module path aliases)
```

A detected Python project gets a different one:

```markdown
Question: "Which Python tools should we configure?"
Options:
  - Type Hints (mypy for type checking)
  - Black (Code formatting)
  - Pylint (Linting and style)
```

With this branching, Samuel's Python students are asked about mypy, Black and Pylint, and his TypeScript students about strict mode, decorators and path aliases.